**Staying under 8 MiB does not guarantee a full read**

A 6 MiB reply from a Model Context Protocol (MCP) tool is small enough for a self-hosted Claude Managed Agents server to accept and keep, since the server's storage maximum for a result is 8 MiB. Don't assume from this that the model took in all 6 MiB, because it might read only a portion of the stored content. The behavior responsible is the shortening of long results, which is distinct from the refusal of responses that exceed 8 MiB.